Midway through a drug study project, a data manager wants to check what background details were recorded and where the number of required participants was saved.

The clinical-trial-protocol-skill from Anthropic's life-sciences repository stores all analysis data as JSON or markdown files, called waypoints, in a `waypoints/` directory. Four of the JSON files answer her questions:

```
waypoints/
├── intervention_metadata.json           # Intervention info, status, initial context
├── 01_clinical_research_summary.json   # Similar trials, FDA guidance, recommendations
├── 02_protocol_metadata.json            # Protocol metadata
└── 02_sample_size_calculation.json      # Statistical sample size calculation
```

The recorded details about the drug, along with its status and initial context, are in `intervention_metadata.json`. The statistical sample size calculation is in `02_sample_size_calculation.json`. If she also wants the similar trials, FDA guidance and recommendations, she opens `01_clinical_research_summary.json`.